Before a spring cleanup, an engineer at a regional newspaper lists what she plans to retire: an old environment, an unused vault, and last year's headline-digest agent. A nightly job still refers to all three, and she asks what each removal would do to it.

That job is a scheduled deployment on self-hosted Claude Managed Agents, and the server reacts in two different ways. If something the scheduled deployment uses, such as an environment or a vault, is archived or missing, the server pauses it. A blocked MCP server host has the same effect. The scheduled deployment's creator can fix the error and unpause it.

Archiving the agent goes further: the server archives the scheduled deployment too. The remedy then is to create another scheduled deployment with an active agent. Retiring the environment or vault pauses her nightly job, while retiring the agent means replacing it.